The version history of an agent in Claude Managed Agents is append-only. An agent is a persisted configuration (model, system prompt, tools, MCP servers, skills), and each update that changes it through `POST /v1/agents/{id}` adds a new numbered version at the end of the history. Earlier entries stay as they were written: there is no way to edit a past version.